Edited history can draw the Claude API 400 `Invalid signature in thinking block`: on any account with Claude Opus 5.6, Sonnet 5.6, Fable 5.2 or Mythos 5.2, and under preserved thinking with Claude Opus 5.5, Sonnet 5.5, Haiku 5.5, Fable 5.1 or Mythos 5.1. Recover once by removing the thinking block that the error names plus each one after it; text and tool calls stay. Consecutive same-role messages or `role: "system"` messages mean all thinking blocks go. With thinking on, which excludes `between_tools` on Claude Sonnet 5.5, another route is setting `prefix_mismatch_behavior: "drop_block"`.